After archiving a Claude Managed Agents (beta) session with a dynamic workflow run open, a client that only watches the stream may show a phase as unfinished forever. The closing events exist, but they no longer arrive on the stream and have to be read by listing the session's events. The guarantee still holds there as everywhere: any phase that starts also ends, and one that remains open at the run's end is closed before `workflow_run.status_ended`. The event that closes it is `workflow_run.phase_ended`.